An Okta administrator at a software company registered one redirect address for Claude Desktop on 3P, but Workforce Identity sign-in to Vertex AI comes back on a different port at every attempt and Okta refuses it.

The app's sign-in redirect returns to a loopback port on the user's computer. In the `inferenceVertexWorkforceOidc` object (since version 1.10628.0), leaving `redirectPort` unset means a free port is used each time. That suits Entra ID, which accepts any loopback port, so Entra deployments leave it unset. Providers that require an exact port match, such as Okta, need a fixed integer:

```json
{
  "inferenceVertexWorkforceOidc": {
    "clientId": "<client ID>",
    "issuer": "https://idp.example.com",
    "redirectPort": 8400
  }
}
```

With this example port, he registers `http://127.0.0.1:8400/callback` at the provider, or `http://localhost:8400/callback` if `redirectHost` is `localhost`.